**Design note: two teams, one Okta authorization server, and the Claude API**

**Context.** The data team and the support team each run an Okta service app on the same custom authorization server. Both reach the Claude API through Workload Identity Federation (WIF), which exchanges an Okta JWT for a short-lived Anthropic access token. Two Anthropic resources govern this: a federation issuer registers the Okta server, and a federation rule says which of its tokens are accepted.

**Issuer.** We register `https://acme.okta.com/oauth2/aus1a2b3c4d5e6f7g8h9` as `issuer_url`. The `/oauth2/<auth-server-id>` segment is required, and Okta's org authorization server is not an option. Getting this URL wrong is the most common Okta-side reason for a failed exchange.

**Risk.** The issuer cannot tell the two apps apart, because service apps on one authorization server share it. A rule without `subject_prefix` would match every service app there, and a third team that registered an app could obtain a federated Anthropic token.

**Rules.** We create one federation rule per service app, two in total, and share none. Each rule sets `subject_prefix` to that app's entire Client ID, with no `*` at the end.

**Future scoping.** Should either team need narrower matching than the Client ID offers, it adds custom claims to the access token in the authorization server's **Claims** tab. Its rule then tests them with the `claims` map or a `condition` written in Common Expression Language (CEL).

**Operations.** A denied exchange can surface as an opaque `401` `authentication_error` reading `Authentication failed`. The on-call engineer looks up the deny reason on the Claude Console's authentication history page, `platform.claude.com/keys/workload-identity?tab=history`.